An application moving from Claude Sonnet 5 to Claude Sonnet 5.5 had two thinking-related checks to make at the September 28, 2026 launch. One concerned the thinking blocks themselves, which Claude Sonnet 5.5 tied to the model and the conversation. The other concerned requests meant to run without up-front thinking, which had used `"disabled"` before. On Claude Sonnet 5.5, such a request needed effort at `high` or below and the setting `thinking: {"type": "between_tools"}`.